**Per-product skill counts: `chat_metrics`, `claude_code_metrics`, `cowork_metrics`**

`chat_metrics.distinct_conversation_skill_used_count` counts the distinct claude.ai conversations in which a skill was used. `claude_code_metrics.distinct_session_skill_used_count` counts distinct Claude Code sessions, and `cowork_metrics.distinct_session_skill_used_count` counts distinct Cowork sessions. All three come from Get Skill Usage in the Claude API (`GET /v1/organizations/analytics/skills`), which is open to Claude Enterprise organizations with a `read:analytics` key. In date-range mode (`starting_date`/`ending_date`) these counts are approximate, with typical error under 2%. They are null on aggregated rows where a distinct count cannot be computed.